**Q: Minimum Zoom Meeting SDK versions for raw data?**

It depends on the feature. The Windows raw video capture guide in the Zoom plugin (Anthropic's knowledge-work-plugins repository) gives four thresholds:

- Raw recording requires SDK 5.9.0+.
- Raw streaming by the host requires SDK 5.11.0+.
- Raw streaming by a non-host requires SDK 5.12.8+.
- Requesting local recording permission requires SDK 5.13.5+.

Raw recording and raw streaming are the SDK's two ways of getting raw YUV420 video and PCM audio. An app on 5.12.8, for instance, meets the version requirement for streaming raw data as a non-host, but it is below the 5.13.5 needed to request local recording permission.